Ravi administers a university department's Anthropic organization. A professor asks how her project workspace's limit compares with the figure for the whole organization, and Ravi wants both numbers in one place.

With the Anthropic Terraform provider (public beta), the `anthropic_workspace_rate_limits` data source puts them side by side. Each element of `items.limits` has `value`, the workspace's number, and `org_limit`, a Number giving the organization-level value for the same limiter type, for reference. `org_limit` is `null` when the organization has no limit configured for that limiter type, so Ravi's comparison has to allow for a missing figure.

```hcl
data "anthropic_workspace_rate_limits" "project" {
  workspace_id = var.workspace_id
}

output "comparison" {
  value = [
    for i in data.anthropic_workspace_rate_limits.project.items :
    [for l in i.limits : { type = l.type, workspace = l.value, org = l.org_limit }]
  ]
}
```